**Q: I came across "NetSuite AI Companion" in the Claude plugin marketplace. What is it actually for?**

NetSuite AI Companion is a plug-in compatible with Claude, and its job is to guide AI assistants that use NetSuite AI Connector. The marketplace listing sums this up in one line: "Guide AI assistants using NetSuite AI Connector." The audience, then, is an assistant that already works with NetSuite through that connector. The plug-in supplies that assistant with direction on matters such as the order in which to select tools and how to format its output. It is published on claude.com under the marketplace's plugins area, at claude.com/marketplace/plugins/netsuite-ai-companion.